Anyone hoping to set stop sequences on a Claude conversation in an iOS 27 (beta) app will find no place for them when the app goes through Apple's Foundation Models framework. The Messages API has the feature, but Apple's provider protocol cannot represent it. As a result, a `LanguageModelSession` backed by Claude for Foundation Models, the Swift package currently in beta, runs without developer-supplied stop sequences.